A contributor needs a small public object that only holds a few fields, and his habit is to declare it with one line of Ruby shorthand. In the Anthropic Ruby SDK (the `anthropic` gem), public value objects are written the longer way. They are plain classes with explicit readers, and they do not use `Data.define` or `Struct`. `Anthropic::APIRequest` and `Anthropic::APIResponse` are the examples that the repository's CLAUDE.md names.

The reason is tooling. `Data.define` and `Struct` synthesize their members, and language servers (LSPs), Sorbet and Steep can't see synthesized members. To follow the pattern, he writes a plain class and declares each reader explicitly in all three surfaces: the Ruby code in `lib/`, the Sorbet signatures in `rbi/` and the RBS signatures in `sig/`.